A two-person startup watches its API bill closely. Jonas runs Haiku in Claude Code for a long cleanup of legacy scripts, where most steps are routine, but he wants stronger planning without paying for a larger model on every turn.

A Haiku main model with an Opus advisor fits that goal. The advisor is a second model that Claude consults at key moments, such as before committing to an approach. This pairing gives the lowest-cost main model with strong planning. He should expect a higher cost than Haiku alone, but lower than switching the main model to Sonnet or Opus.

```bash
claude --advisor opus
```

Haiku 4.5 accepts Opus as advisor. Haiku 5.5 accepts Opus 4.7 or later and requires Claude Code v2.1.293 or later. The advisor tool is deprecated and turns off for Anthropic Console accounts on January 5, 2027 UTC.